**Q: I'm new to the claude-for-legal tabular-review skill. When I open the main tab of its Excel file, how are the rows and columns arranged?**

The main tab is called `Review`, and the skill's Excel Output Spec fixes its layout. Row 1 is a merged cell carrying the work-product header, which comes from the `## Outputs` section of the corporate-legal plugin's config. Row 2 holds the column labels. From row 3 down, each document gets one row.

Across the sheet, column A shows the document name or path. Columns B onward hold one column for each column defined in the review schema, kept in schema order.